**Fixed instructions followed by fresh query results**

Picture a reporting service that sends the Claude API the same long instructions each time, followed by database rows fetched for that call alone. Because the rows never repeat, a cache entry that includes them is written at a premium and never read again, which is a pure surcharge. That is where the breakpoint lands under automatic caching, the top-level `cache_control` mode, since it targets the end of the prompt. The same holds for any per-request context or single-use question at the tail. The fix is an explicit `cache_control` marker on the block where the shared instructions end.